Rafael is moving a small Claude API script from his laptop to a shared build server. The key currently sits inside the code where the client is created, and he wants to know whether the script can pick it up some other way.

It can. The evaluation answers in the Claude Cookbook guide on retrieval augmented generation, published July 2, 2024, describe two ways to specify an Anthropic API key. One is to pass the key directly when initializing the Anthropic client, as Rafael does now. The other is to set it as an environment variable named exactly `ANTHROPIC_API_KEY`:

```bash
export ANTHROPIC_API_KEY="your-key"
```

The environment variable suits his move: he sets it on the build server and removes the literal key from the script.